A developer builds a supplier-comparison agent for a restaurant chain. The agent searches vendor sites and writes a price summary. She wants the finished work graded automatically, and her draft criteria include "open each cited link and confirm the price on the live page."

That check does not fit the grader. In Claude Managed Agents, the outcome grader, which evaluates the agent's result, runs without the `web_search` and `web_fetch` tools. Enabling those tools in the agent's `agent_toolset_20260401`, or adding the vendors to `allowed_domains`, gives web access to the agent doing the work. It does not give the grader a way to search or fetch pages.

She rewrites the criteria so they can be judged without a web lookup, for example that every price in the summary names its vendor and lists a URL. Checking the live pages stays part of the agent's own task.